A missing name does not by itself show that a project was deleted, because private and unnamed projects also return `null` for `project_name`. Deletion shows in the status: a deleted project has a `null` status in place of `active` or `archived`. When reading Claude Enterprise Analytics API rows for the new projects experience from `/v1/organizations/analytics/projects`, the field that holds this status is `project_status`.